Captions in a meeting built with the Zoom Meeting SDK can come from a person or from speech recognition. When the host assigns someone to type them, the feature is called manual closed captions; when speech is turned into text automatically, with translation as an option, it is called live transcription. Multi-language translation works for either one, provided it has been enabled. The Zoom plugin's Windows captions guide, in Anthropic's knowledge-work-plugins repository, says the SDK offers both through a single interface, `IClosedCaptionController`.